The Crossbeam plugin for Claude lists 16 tools in the Claude marketplace. Five of them have names that begin with `find`:

- `find_new_accounts`
- `find_overlapping_accounts_and_leads`
- `find_overlapping_partners`
- `find_partner_recommendations`
- `find_partner_shared_contacts`

The other eleven tools in the Crossbeam listing start with `get`, `invite`, `open` or `search`.